No change to TRES Finance data is made from the reconciliation gap dashboard itself, since the page sends no HTTP requests and only displays information. Mutations are left to Claude, which runs them once the user pastes a prompt into the chat. That prompt reaches the clipboard through a blue Plug button or a purple Auto-fill button at the end of each row, and a toast confirms it: "Prompt copied — paste it in the Claude chat to resolve this gap." The design comes from `tres-recon-gaps`, a skill in the TRES Finance plugin for Claude Code.